**I'm building the event handler for our sessions. Which events tell me about a broken MCP credential and its retries?**

Watch for `session.error`. In Claude Managed Agents, when a vault credential is invalid for an MCP server that the agent declares, the session is still created successfully, and a `session.error` event describes the MCP auth failure. An error handler around the create call alone won't see it.

For retries, follow the status events. Authentication is attempted again at the next transition from `session.status_idle` to `session.status_running`.

One frequent cause is worth checking when the error appears: hosted MCP servers such as `mcp.linear.app` typically require OAuth bearer tokens, and the service's native REST API key belongs to a different auth system.